**`←` with the `/btw` overlay open**

`←` detaches from an attached Claude Code background session even while the `/btw` overlay, which holds a side question, is open. This requires Claude Code v2.1.257 or later. A side question that's still answering keeps running while you're away. The next time you attach, the overlay reopens with the question in progress or with its answer. Detaching with `←` returns you to agent view, the research-preview screen opened with `claude agents`.